A 404 from a plugin marketplace read in the Anthropic Terraform provider can come from the organization that was requested. For a `read:org_audit` or `read:compliance_org_data` key created for all of a parent's linked organizations, the organization may not be a child of that parent, or it may lack the Plugins API. For every other key, naming any organization but its own gives the 404. The argument involved is `organization_id` on `anthropic_beta_plugin_marketplace`; it is optional in the schema, yet keys without an organization of their own have to set it every time.

```hcl
data "anthropic_beta_plugin_marketplace" "lookup" {
  organization_id = "org_..."
  marketplace_id  = "marketplace_..."
}
```